A product manager evaluating AI tools for his team notices that Claude's ability to operate a computer carries warnings that it may fail on complex work. He asks why a company would release something it describes as unfinished.

Anthropic gave its reason when it announced computer use in Claude Cowork and Claude Code, the capability that lets Claude point, click and navigate on screen. It shared the feature early, as a research preview, because it wanted to learn where the capability works and where it falls short. Anthropic said it had taken the same approach with Claude Cowork. In its words, "We're sharing it early because we want to learn where it works and where it falls short—just like we did with Claude Cowork."